Grade, revise, grade again: that cycle is what a Claude Managed Agents (beta) session runs once it has been given an outcome, meaning a deliverable paired with the developer's rubric. The session's harness scores every iteration against that rubric, and the agent keeps reworking its output until it passes. A developer who wants more rounds than the default of 3 can ask for up to 20. The cycle begins when the client sends a `user.define_outcome` event, and the count is set by that event's optional `max_iterations` field.